**Getting Claude's answer piece by piece in Node**

*My TypeScript script waits for Claude's whole answer before showing anything. Is there a call in `@anthropic-ai/sdk` that hands me the output while it's still being written?*

Yes. In the Claude API TypeScript SDK, call `client.messages.stream()` with `model`, `max_tokens` and `messages`. It returns a stream of events, which you read with a `for await` loop:

```typescript
import Anthropic from "@anthropic-ai/sdk";

const client = new Anthropic();

const stream = client.messages.stream({
  model: "claude-opus-5-6",
  max_tokens: 64000,
  messages: [{ role: "user", content: "Describe a lighthouse at dawn" }],
});

for await (const event of stream) {
  console.log(event.type);
}
```

Each pass through the loop gives you one event object, and `event.type` identifies its kind, such as `content_block_start` or `content_block_delta`. Your code branches on that value to decide what to show.